**Design note: prompts for a document management MCP server**

*Context.* Our server implements the Model Context Protocol (MCP) and manages documents. We plan to add MCP prompts, the pre-built instruction templates that a server offers to its clients.

*Scope.* MCP prompts work best when specialized for the server's domain, so ours will cover formatting, summarizing and analyzing documents. Prompts for generating reports or visualizations are the kind that a data analysis server would offer, and we leave them out.

*Who does the prompt engineering.* We do, as the server authors. We can take the time to craft, test and evaluate each prompt until it works consistently across different scenarios. Our users then benefit from that work, and none of them has to become a prompt engineering expert.

*First prompt.* We start with `format`, modeled on the example in Claude Academy's Introduction to Model Context Protocol course. The intended flow is:

1. The user types `/` and sees the available commands.
2. The user picks `format` and gives a document ID, as in `/format doc_id`.
3. Claude uses our prompt to read the document and reformat it.
4. The document ends up as clean markdown with proper headers, lists and formatting.

*Verification.* Each prompt goes through the MCP Inspector before deployment. The Inspector shows exactly which messages Claude will be sent and how variables are interpolated into the template. For `format`, we will enter a document ID and check that it appears where the template expects it, so that the prompt is verified before users depend on it.